Chat deletion by a user in claude.ai usually extends to the content tied to that chat: attached files, files generated by tools, and artifacts. Some exceptions exist, so not every item is certain to be removed. In the Claude Compliance API the chat remains listed afterward, while a request for the ID of any content that was deleted with it returns 404 `not_found_error`.